Three cases face a Cowork user whose request was blocked by a Claude Enterprise organization's AI security server. If the problem is text in their most recent message, they edit it. If it is in a file, an edit won't do, since attached files go out again, and the choice is **New task**. If it is in an older message, **New task** is again the choice. **Restart from here** sends the entire message as it was. The block itself is an Inference hooks denial.